Grace manages a yoga studio and has little time to inspect drafts. She wants to know that the graphics put in front of her already show her own studio photos.

The social-content-engine skill in Anthropic's small-business plugin gives Claude a verification step for this. After a Canva autofill job (the call that fills a template with content) succeeds, Claude is to export each design to a permanent PNG through `POST /exports` or the `export-design` MCP tool. It then looks at each PNG and confirms that it contains real assets, not Canva's default landscape, gray rectangles or lorem-ipsum text. Designs reach the owner only after this visual check passes. The step exists because a job can report `status: success` and still render placeholder graphics when an image's `asset_id` was empty, stale or wrong-typed.